Organization webhook endpoints in the Claude API are capped at 32 per organization. The cap counts every endpoint, whether its `state` is `"enabled"` or `"disabled"`. An organization with 20 enabled endpoints and 12 disabled ones has therefore reached the maximum. These endpoints, which are HTTPS URLs that receive event deliveries from Anthropic, are a beta feature created with `POST /v1/organizations/webhooks` and the header `anthropic-beta: webhooks-2026-10-07`.